**Three things that sound like a workspace ID**

Notes handed to a new developer at an architecture studio list a "team ID" beginning with `T`, another value beginning with `wrkspc_`, and several starting with `C`. She needs to filter Claude's Slack setup by the studio's Slack workspace.

For the Claude Tag API, in beta and limited to Claude Enterprise organizations, the first letter identifies Slack's own IDs:

- A workspace ID starts with `T`, or with `E` for an Enterprise Grid.
- A channel ID starts with `C` or `G`.

Slack's API calls a workspace a team, so the team ID is the workspace ID that she wants. It goes in the `slack_workspace_id` query parameter and appears as `slack.workspace_id`. The `C` values suit the `slack_channel_id` query parameter. The `wrkspc_` value identifies a Claude Platform workspace and is unrelated.